A user might want to produce an API from a natural-language description, look through an existing API library, or check that a specification meets the organization's governance policies. The Claude marketplace on claude.com has a listing that claims all three tasks: generation from natural language, exploration and search of the library "with full context," and validation of specifications against those policies. That listing is for Swagger.